`background_tasks_changed` gained an extra trigger in version 0.3.239 of the Claude Agent SDK for TypeScript. That version made a repeated `initialize` on a running process be followed by this message, carrying a snapshot of the live background tasks. The snapshot serves reconnecting hosts, which can use it to see work that is still running in the process.